A fresh session per invocation is one of three session designs for a scheduled Claude Agent SDK job, next to resuming the previous session and starting fresh with the prior findings fed in. Each run begins empty, so it fits work in which every unit gets judged on its own. The Claude Cookbook scheduled repository reviewer recipe gives a CI reviewer that gates pull requests as the example: no old opinions and no carried context should steer the current verdict.